**Q: Can `call-list` give me eight leads instead of five? And for a day other than today?**

A: Yes to both. The `call-list` skill in Anthropic's Small Business plugin, which builds a ranked list of leads to phone, accepts two optional arguments. `--n` sets the number of leads to surface; its default is `5` and it accepts 1–10, so eight is within range. `--date` sets the date to build the call list for, written in `YYYY-MM-DD` format, and it defaults to today. Leave both out and you get five leads for today. A count above ten falls outside the range that `--n` supports.